Priya leads a small backend team that started using an AI coding agent last month. She wants something to send her developers that explains how to set the agent up for their repository, so each person doesn't invent a different approach.

Anthropic published such an article on November 25, 2025, titled "Using CLAUDE.md files: Customizing Claude Code for your codebase." It is described as a practical guide to using CLAUDE.md files to optimize one's use of Claude Code, with a listed reading time of 13 minutes. A CLAUDE.md file is a configuration file that gives Claude project-specific context in every conversation. The article walks through how to structure that file, shares best practices, and offers tips for getting the most out of Claude Code. Priya can send her team the link and have them read it before they write their first file.